**Where the generated text appears in a Claude Messages API response**

To read what Claude wrote after a call to `POST /v1/messages`, look inside an array of blocks instead of expecting a string at the top level of the response. In the sample reply of the Claude Messages API, the sentence "Hi! My name is Claude." is the `text` value of a block whose `type` is `"text"` and whose `citations` value is `null`:

```json
{"citations": null, "text": "Hi! My name is Claude.", "type": "text"}
```

The array that carries such blocks is the top-level field named `content`.